An operations lead at a small nonprofit, Aiko, watched an automated research run finish and now sees several folders of notes, data and images. What she needs is the single document to send to her board.

She ran the Multi-Agent Research System, the Python `research-agent` demo in the `anthropics/claude-agent-sdk-demos` repository, and her document is in `files/reports/`. That folder holds the output of the Report Writer, the subagent (specialized helper agent) that the Lead Agent spawns last. The Report Writer creates the final PDF reports with the visuals embedded in them, so Aiko does not have to paste charts in by hand.

The Report Writer has five tools: `Skill`, `Write`, `Glob`, `Read` and `Bash`. It is the only agent in the demo that has `Skill`.